**Q: My MCP server processes thousands of small items. Is it OK to fire a progress notification for every single one?**

Throttle them instead. Model Context Protocol (MCP) version 2026-07-28 lets a server send `notifications/progress` messages at whatever frequency it deems appropriate, but it also says both parties SHOULD implement rate limiting to prevent flooding. One notification per item across thousands of items is the kind of volume that advice is aimed at.

The recommendation covers clients as well as servers, so a client should have its own rate limiting for progress notifications. On the server, you might report after a batch of items. Just make sure the `progress` value increases with each notification you do send.